**The 1.5-second limit for background commands**

A background command gets 1.5 seconds to end after Claude Code asks it to stop, and if it is still running at that point it is force-killed. The limit addressed a gap in fullscreen mode, where background commands could previously be left running. It applies when you exit, and it was introduced as a change to exit in Claude Code 2.1.300 (October 14, 2026).